**Scopes for creating, reading, updating and deleting Zoom tasks**

Five endpoints handle the basic life of a task in Zoom Tasks, and four of them offer an `:admin` scope. The granular OAuth scopes reference of the Zoom plugin in anthropics/knowledge-work-plugins gives:

```
Update  tasks:update:task       tasks:update:task:admin
Delete  tasks:delete:task       tasks:delete:task:admin
Get     tasks:read:task         tasks:read:task:admin
List    tasks:read:list_tasks   tasks:read:list_tasks:admin
Create  tasks:write:task
```

Creation is the exception, with the plain `tasks:write:task` alone in its row.